An affiliate partner emails Lucía, a marketing manager for a language-learning app, to say their campaign tripled new signups last week. Her own logs of user activity barely moved. She needs to know which account to believe.

This mismatch is the trigger named for the skill `what-if-the-detective-built-this`, which comes with the Claude marketplace plugin "What If the Detective Built This" by Lex. The skill's description says to load it "when a partner reports a jump in signups, sales or traffic but your own activity records disagree." Two conditions define the case: the partner claims an increase, and the user's records don't show it. Lucía has both, and a reported spike in sales or site visits would qualify too. The description says the skill is for investigating suspicious results before approving a payment or acting on a claim.